An operations coordinator notices that Claude gave a ranked list of causes for a failed compressor an hour ago and has done nothing since. She goes looking for a sign-off she may have missed.

In the `breakdown-to-next-report` skill of Anthropic's Claude for Manufacturing plugin, that wait is step 4, where the technician works the ranked list. The skill describes it as the pause and says it "is not a gate the plugin enforces." The chain pauses by nature, because a person is working at a physical machine, and it simply has nothing to do until they are done. What the coordinator is waiting for is the technician, not an approval. Step 5 comes next, feeding the diagnosis and the resulting downtime into the next production report through `daily-production-report`.